An IT administrator, Owen, is preparing laptops for a team that will run the Claude Cookbook example in which a Claude Agent SDK (Python) agent works with GitHub. The Python packages and tokens are in place, and a developer asks why a container tool is also on the checklist.

Docker is required because the official GitHub MCP server, which supplies the agent's GitHub tools over the Model Context Protocol, runs in a containerized environment for security and isolation. The example's server definition uses `"command": "docker"` to run the image `ghcr.io/github/github-mcp-server`.

Owen installs Docker Desktop from docker.com on each laptop and makes sure that it is running, which the Docker icon in the system tray shows. He then verifies the installation in a terminal:

```
docker --version
```

If Docker won't start on one of the machines, he checks that virtualization is enabled in the BIOS.